**I assumed an MCP "resource updated" message would push the new contents to me. Where does it actually fit in the overall exchange?**

The notification signals a change, and your client fetches the new contents itself. The resources message flow in the Model Context Protocol (MCP) specification version 2026-07-28 runs like this:

1. The client discovers resources with `resources/list`.
2. It discovers resource templates (parameterized URIs) with `resources/templates/list`.
3. It retrieves contents with `resources/read`.
4. It subscribes by sending `subscriptions/listen` with `resourceSubscriptions`, and the server confirms with `notifications/subscriptions/acknowledged`.
5. When a watched resource changes, the server sends `notifications/resources/updated`.
6. The client sends `resources/read` again and receives the updated contents.